Rising revenue does not remove the fragility of a business that gets more than 80% of its revenue through a single channel. That situation is rated red by default, and the flag stands even with an upward trend. A channel holding 60% to 80% is rated yellow, and green requires that no channel exceed 60%. The growth-pulse skill in Anthropic's small-business plugin calls this check channel concentration, and treats its cutoffs as defaults for the owner to adjust.